**Turning several ranks into one score**

To give a text chunk a single score from multiple result lists, take its rank in each list, add a constant, take the reciprocal, and sum those values. The constant is called `k` and is typically set to 60. Chunks with larger totals are the more relevant ones. Written out for a document `d` whose rank in the i-th search result is `rank_i(d)`, the calculation is:

```
RRF_score(d) = Σ(1 / (k + rank_i(d)))
```

This is Reciprocal Rank Fusion, the merge step in the hybrid retrieval-augmented generation (RAG) pipeline of Claude Academy's course on Claude with Google Cloud's Vertex AI.